Client ID Metadata Documents are one of three ways for an MCP client to obtain a client ID under Model Context Protocol (MCP) authorization for HTTP-based transports, version 2026-07-28. The client uses an HTTPS URL as its `client_id`. The authorization server detects that the `client_id` is formatted as a URL, fetches the JSON metadata document from it, and then validates the metadata and the `redirect_uris`.